**Common uses of MCP resources**

Resources are the Model Context Protocol (MCP) server primitive that application code controls, and they bring data into an app. Three common uses are:

- Populating autocomplete options in the app's user interface.
- Fetching documents to display in a file picker.
- Adding context to messages before they are sent to Claude.

In each case the app determines when the data is fetched and how it is used.